**Autocomplete shows nothing under `client.beta.threads` in the Python SDK. Where did the thread methods for Managed Agents go?**

They are nested under sessions, because a thread belongs to a session. For Claude Managed Agents (beta), the namespace is `client.beta.sessions.threads`:

```python
threads = client.beta.sessions.threads

threads.list(session_id)
threads.retrieve(thread_id, session_id=session_id)
threads.archive(thread_id, session_id=session_id)
threads.events.list(thread_id, session_id=session_id)
threads.events.stream(thread_id, session_id=session_id)
```

Only `.list` takes the session ID as its positional argument. The other four lead with the thread ID and take `session_id` as a keyword. Event access sits one level deeper, under `.events`. The SDK adds the `managed-agents-2026-04-01` beta header to these calls automatically.